**Q: Which HTTP call changes an existing Workspace in the Claude API? PATCH? PUT?**

Neither one. The Claude API's Update Workspace endpoint uses POST: `POST /v1/organizations/workspaces/{workspace_id}`. The only path parameter is `workspace_id`, a string identifying the Workspace you want to modify. An `anthropic-version` header is accepted but optional. The new settings go in the JSON body, and a successful call gives you back a `Workspace` object.

```bash
curl https://api.anthropic.com/v1/organizations/workspaces/$WORKSPACE_ID \
    -H 'Content-Type: application/json' \
    -H 'anthropic-version: 2026-10-21' \
    -H "Authorization: Bearer $ANTHROPIC_API_KEY" \
    -d '{"name": "Workspace Name"}'
```

In this command, `$WORKSPACE_ID` supplies the `workspace_id` segment of the URL.